**Q: A teammate says the thinking block in a Claude API response is Claude's inner monologue, word for word. It reads too tidy to me. Who's right?**

You are. Thinking is the work that Claude does before it answers, and the text that appears in a thinking block is a summary of that work. Claude's full thinking goes to a different model, which writes the summary and keeps the key ideas. The block therefore shows the main points of Claude's reasoning, but the wording comes from the summarizing model and is not a transcript. Switching the `display` setting won't change that, because none of its values returns the raw thinking.